**Tool changes, threads, fallback and hooks beside async tools**

Four Claude Messages API features differ in how they combine with async tools:

- Mid-conversation tool changes, which add or withdraw a tool, are supported.
- Message threads are supported with limits.
- Server-side fallback is supported with limits.
- Inference hooks are available only to Claude Enterprise organizations.

The first three entries describe a level of support, while the last is a restriction on which organizations have access.